**Q: In Claude for Government, is "Export and import between computers" all or nothing for the agency, or can we enable it for just one team? And who has the authority?**

It can be scoped. This setting lets members move their Claude Desktop data to a new computer with a zip file, and two roles control it. A tenant administrator, who manages the agency's whole deployment, can set it for the entire tenant and can also lock it. An organization owner can set it for their own organization. For a narrower rollout, either role can set it for a single directory group, which fits the one-team case. The setting is off by default, and the exported zip file is not encrypted.